# Decision guide: fix a blocked skill, or allow it?

When skill and plugin security scanning on the Claude Enterprise plan fails a skill or plugin, the version is marked **Blocked** and can't be used. There are two ways forward: change the files, or have the version allowed past the scan.

**Fix it when the banner points to something you can change.** The person who added the skill or plugin uses the banner's reason to edit the files, such as deleting a step that sends a report to an outside service, and then uploads the new files. An actual edit is necessary, since the same files get the same result every time they're uploaded.

**Ask for an allow when you think the scan got it wrong.** Take it to someone with the authority: an Owner, a Primary Owner, or a member whose custom role sets **Libraries** to **Can manage**. These people can allow a blocked version, and can also remove the warning from a version that has one, wherever the banner shows that option.

**If you're the one deciding, weigh the reach.**

| Question | Answer |
| :- | :- |
| Who does the allow affect? | Everyone in the organization with access to the skill or plugin |
| What if it's an update waiting to replace an earlier version? | Members get the update |
| Are later versions covered? | No, the next version is scanned again |

Read the files before allowing a version, and allow it only if you trust the people and place it came from.